**Q: If I remember right, PwC's comment on the Cowork plugins launch was about bringing agents to finance teams. Who said it, and is that accurate?**

That's accurate. The comment came from Sanjay Subramanian, PwC's Anthropic Alliance Leader, in Anthropic's February 24, 2026 Cowork announcement. He said: "Three waves have reshaped professional work: productivity tools, cloud and search, and now agentic AI." He went on to say that PwC is partnering with Anthropic to bring enterprise-grade agents into the office of the CFO. In his account, this makes finance teams a more strategic and valuable function by giving every team member tools to do more ambitious work and make better decisions.